**Q: I wrote a really long prompt and Claude Code answered with a 500 Internal server error. Do I have to paste the whole thing again?**

You don't. Your original message is still in the conversation, so wait a minute and type `try again`.

While you wait, look for active incidents at status.claude.com, or at the provider status page named in the error message if you use a different provider.

If the error persists and no incident is posted, send a report so Anthropic can investigate with your request details:

```text
/feedback
```

The `/feedback` command is unavailable in some environments.